Suspect housings are sitting in two places inside the plant: some are queued beside the next machine, and others are boxed in the warehouse. A shift supervisor with few people available asks which to handle first.

The `ncr-writeup` skill in Anthropic's Claude for Manufacturing plugin lists these as two containment locations. `wip_at_machine` is found from `inventory` rows at the cell or machine, plus `production_output`. Its typical action is to stop the next operation and hold the parts at the cell, and its usual urgency is immediate. `finished_goods` is found from `inventory` rows at a warehouse or cage location. Its typical action is to move the parts to quarantine and tag them with the reference of the nonconformance report (NCR), usually the same day. By that ordering, the supervisor deals with the cell first.